**The cost hill-climb guide**

The cost hill-climb guide in the `/claude-api` skill narrows the general eval improvement loop to one objective, lower cost for a Claude app. It adds three things: a search order for levers, pre-registered adoption gates, and stopping rules specific to cost. The skill also carries a cost-optimization checklist aimed at the same goal for situations with no eval. Within a hillclimb loop, the cost hill-climb guide is the one to follow.